An internal auditor spends her afternoons approving purchases that plainly follow the rules, with only a few that need real thought. She wants to know whether any vendor plans to take the obvious ones off her desk.

David Horn, who leads AI at Brex, gave this as an example of the future Brex is building toward with Claude. In Anthropic's Brex case study, he described an AI "having a deep understanding of the company’s policies and SOPs so that all review and audit actions for clear-cut spend cases can be fully automated, escalating only the grey areas to humans for judgment calls." SOPs are standard operating procedures. The division of work follows from that understanding: the AI would handle review and audit for clear-cut spending, and a person like the auditor would decide only the grey areas. Horn presented this as an aim for the future.